A chip-design company runs its engineering tools in its own data center and wants its Claude agents to live there too. The platform team has looked at self-hosted sandboxes for Claude Managed Agents, but it wants agent definitions and past sessions kept alongside its other systems as well.

Self-hosted Claude Managed Agents, launched on November 12, 2026, covers that wider goal. The organization runs the whole Managed Agents service on its own infrastructure, not only the sandboxes. Agents, sessions, and session history are stored on that infrastructure.

Model requests still go out from the server to a provider that the organization chooses, which is Anthropic by default. To request access, the company contacts its Anthropic account team.